**Which delegate callbacks handle transcription events in the Zoom plugin's Windows Video SDK sample?**

Four of them. In the live transcription example of the partner-built Zoom plugin (anthropics/knowledge-work-plugins repository), the `MyDelegate` class derives from `IZoomVideoSDKDelegate` and passes each transcription event to a method of `TranscriptionManager`, the example's wrapper class, held in `m_transcription`. Status changes go to `OnStatusChanged`, caption messages to `OnMessageReceived`, original-language messages (the text before translation) to `OnOriginalLanguageReceived`, and errors to `OnError`.

```cpp
void onLiveTranscriptionStatus(ZoomVideoSDKLiveTranscriptionStatus status) override {
    m_transcription->OnStatusChanged(status);
}

void onLiveTranscriptionMsgInfoReceived(ILiveTranscriptionMessageInfo* info) override {
    m_transcription->OnMessageReceived(info);
}

void onOriginalLanguageMsgReceived(ILiveTranscriptionMessageInfo* info) override {
    m_transcription->OnOriginalLanguageReceived(info);
}

void onLiveTranscriptionMsgError(ILiveTranscriptionLanguage* spoken,
                                  ILiveTranscriptionLanguage* transcript) override {
    m_transcription->OnError(spoken, transcript);
}
```